Picture a parent organization with three organizations beneath it and a program that must work with all three. Creating an Enterprise Admin API key in claude.ai won't do it alone, since such a key serves just the organization where it was made. One option is three keys, one created in each organization. A single key becomes possible when the parent includes a Claude Enterprise organization and has enrolled in Centralized Management.